Every month, an operations administrator named Yusuf combs through repositories and laptops, removing tool-server approvals that engineers have slipped into their own Claude Code settings. He wants the company's list to be the only one that counts.

The managed-only Boolean `allowManagedMcpServersOnly` replaces that chore. At its default, `false`, the `allowedMcpServers` allowlists of MCP servers from every settings scope merge. Set to `true`, it makes Claude Code read `allowedMcpServers` from managed settings alone and ignore allowlists in user, project and local settings.

```json
{
  "allowManagedMcpServersOnly": true,
  "allowedMcpServers": [
    { "serverCommand": ["npx", "-y", "@modelcontextprotocol/server-filesystem"] }
  ]
}
```

Yusuf deploys this in managed settings. Engineers keep the ability to restrict further: `deniedMcpServers` entries in their user settings can still block servers, and a denied server stays blocked even if it matches the allowlist.